**Q: If Claude Code runs a deployment or writes to my database and it goes badly, I can just rewind to a checkpoint, right?**

You can't. Checkpoints in Claude Code are snapshots of the files Claude edits, and they cover file changes only. Anything that affects a remote system, including databases, APIs and deployments, can't be checkpointed, so pressing `Esc` twice won't reverse it.

The way to control those actions is up front, through your permission mode and permission rules, which determine what Claude can do without asking you. Manual mode, for example, has Claude ask before shell commands and file edits, which lets you see a deployment command before it runs.